**Design Note: Client Handlers and Server-Side Tools in One Go Codebase**

Our Go service uses two beta Claude API features, and they assign different responsibilities to our code. This note records what each requires.

**Tools we execute.** Our `send_email` tool runs through the Go SDK's tool runner (`BetaToolRunner`, package `toolrunner`). We build it with `toolrunner.NewBetaToolFromJSONSchema("send_email", "Send an email", handler)`. The input type `SendEmailInput` has one required string field, `To`. The handler's signature is `func(ctx context.Context, input SendEmailInput) (anthropic.BetaToolResultBlockParamContentUnion, error)`.

The runner runs every tool Claude calls and appends the messages itself, so our loop around it cannot turn a call down. Approval therefore opens the handler, using our own `approved` function before our `sendEmail` function is called:

```go
if !approved(input.To) {
    return anthropic.BetaToolResultBlockParamContentUnion{}, fmt.Errorf("denied by the user: %s", input.To)
}
```

When this branch is taken, nothing is sent, and Claude sees the denial text in a `tool_result` flagged `is_error: true`.

**The tool the server executes.** The advisor tool lets a request name an advisor model in addition to its top-level executor model. It is server-side, so we write no handler for it and return no `tool_result`. Our work is limited to building the request. We call `client.Beta.Messages.New` with `anthropic.BetaMessageNewParams`, declare the tool, and include this field:

```go
Betas: []anthropic.AnthropicBeta{anthropic.AnthropicBetaAdvisorTool2026_03_01},
```

**Review checklist.** For runner tools, reviewers confirm that the gate precedes the work. For advisor requests, reviewers confirm the beta method, the beta parameter type and the `Betas` entry.